Before enabling background exports in an accounting assistant, a developer asks two things. Does the system prompt need boilerplate that explains waiting? And must the code strip or read anything that comes back with it?

Neither is needed for the text that the Claude API supplies itself. Async tools on the Messages API let the application answer a slow call with `status: "running"` and deliver the result later, and they require the wait tool to be declared in `tools`. With that tool declared, the API might add a short paragraph to the system prompt. The paragraph doesn't count toward input tokens, but it does take up some of the context window.

The API also adds short text to running and late results, and that text does count toward input tokens. The application writes none of this added text and parses none of it.